# Proposal: validate changes before our PDF Agent Skill applies them

**Background.** Our Agent Skill, a folder of instructions and scripts that Claude uses in a code execution environment, updates PDF forms from spreadsheets. A typical job changes 50 fields, and at present nothing checks Claude's intended edits before they are written.

**Risk.** Claude can make mistakes on complex, open-ended tasks. With no validation in a 50-field update, it might:

1. refer to a field that the form does not have,
2. produce values that conflict with each other,
3. leave out a required field, or
4. apply an update incorrectly.

**Proposed change.** Adopt the pattern called plan-validate-execute. Claude first records what it intends to do in a structured format, a script examines that plan, and execution follows the check. For this Skill the plan is an intermediate file, `changes.json`, and two new steps go between analysis and execution:

```text
analyze → create plan file → validate plan → execute → verify
```

**Expected gains.**

- Problems surface early, because validation happens before any change is applied.
- The check is machine-verifiable: a script gives an objective result.
- Planning is reversible, since Claude can revise `changes.json` repeatedly without touching the original files.
- Debugging is clearer, because error messages point to specific problems.

**Fit.** The pattern is meant for batch operations, destructive changes, complex validation rules and high-stakes operations. Updating 50 fields in one job is a batch operation, which puts this Skill within its intended range.

**Work required.** We need to write the validation script and revise `SKILL.md`, the Skill's instruction file, so that it lists the five steps in order.